**Some turns come back with no reasoning**

A developer's travel-planning chatbot shows a "how I worked this out" box above each reply. The box fills when a user asks for a five-city itinerary, yet it stays empty when the same user asks a quick follow-up. He suspects a bug in his parser.

The chatbot uses adaptive thinking on the Claude API. Thinking is the work that Claude does before it answers, and with the `adaptive` thinking type, Claude determines for each request whether to think. It does not think on every request, so a single conversation can mix turns with thinking and turns without it.

A turn without thinking is expected under adaptive thinking. The developer should treat thinking as optional on each turn, showing the box when there is a summary to show and leaving it out otherwise.